The Claap plugin gives Claude two routes into a sales pipeline. Claude can query deals, companies and contacts together with their CRM fields, or it can pull one of the views saved in Claap. The saved views named in Claap's Claude marketplace listing are MEDDIC, SPICED and objection trackers. Pulling a view returns the answer in the format the sales team already uses.